During a pilot, one data engineer starts `claude` on a freshly configured laptop and is never asked to log in through the agency's sign-in screen. Months earlier he had pointed the tool at Amazon Bedrock for another project.

That leftover choice explains it. On a device set up for Claude for Government, where Claude Code is in early access, a cloud provider selected earlier in the user's environment or Claude Code settings still applies whenever Claude Code has no gateway sign-in for that user. This happens, for example, before the first sign-in or after a sign-in expires. Claude Code then uses that provider instead of requiring the gateway sign-in, and since only a gateway sign-in delivers the organization's settings, those do not arrive.

The administrator should remove the provider selection, checking both the user's environment and their Claude Code settings, from every device being set up for Claude for Government.